**Apply** and **View** are two labels that the **Enterprise Frontier Safeguards** card can show in Anthropic's Verification Portal (portal.anthropic.com). Apply means the next step is to apply for Enterprise Frontier Safeguards, which is in beta on Claude Platform and limited to eligible organizations. View means your company has already applied, so what remains is to wait for the decision.